**Annotated commands: granting Anthropic access to a Cloud KMS key and reading its name**

These gcloud CLI commands finish the Google Cloud part of setting up customer-managed encryption keys (CMEK) for Claude, once the labeled Cloud KMS key exists.

*Binding one: cryptographic use.*

```bash
gcloud kms keys add-iam-policy-binding <your-key-name> \
  --project=<your-project-id> \
  --location=<region> \
  --keyring=<your-keyring-name> \
  --member="serviceAccount:anthropic-cmek-client-us@gcp-anthropic-cmek-clients.iam.gserviceaccount.com" \
  --role=roles/cloudkms.cryptoKeyEncrypterDecrypter
```

The role appears in the console as Cloud KMS CryptoKey Encrypter/Decrypter. The command names the key, which matches the intended scope: the key itself, not its key ring or project.

*Binding two: viewer.*

```bash
gcloud kms keys add-iam-policy-binding <your-key-name> \
  --project=<your-project-id> \
  --location=<region> \
  --keyring=<your-keyring-name> \
  --member="serviceAccount:anthropic-cmek-client-us@gcp-anthropic-cmek-clients.iam.gserviceaccount.com" \
  --role=roles/cloudkms.viewer
```

Only `--role` differs, here giving Cloud KMS Viewer. Both bindings are required, so run both commands, and use no member address received by email or chat.

*A policy that can stop the bindings.* Domain restricted sharing, the constraint `constraints/iam.allowedPolicyMemberDomains`, blocks grants to Anthropic's service account wherever a Google Cloud organization enforces it. Two remedies exist: a project-level exception, or allowing Anthropic's Cloud Identity customer ID, which you obtain by contacting Anthropic.

*Reading the resource name.*

```bash
gcloud kms keys describe <your-key-name> \
  --project=<your-project-id> \
  --location=<region> \
  --keyring=<your-keyring-name> \
  --format="value(name)"
```

The output follows the pattern `projects/<your-project-id>/locations/<region>/keyRings/<your-keyring-name>/cryptoKeys/<your-key-name>`. The person who adds the key in Claude needs this whole string. **Copy resource name**, in the key's **Actions** menu in the Google Cloud console, supplies the same value.